**Restrict to roles with Claude Tag access** is an Enterprise plan toggle on the **Advanced** tab of **Claude's access > Channels > Slack**, and an Owner changes it. Turned on, it limits who can use Claude Tag in Slack Connect channels, which your workspace shares with another company. Someone from that company who mentions `@Claude` to start a conversation gets a message only they can see, and in an existing thread Claude declines their request. The toggle applies to channels and DMs alike, so members of your workspace lose access too if they lack a role that grants **Claude Tag in Slack**.